**Q: `guest_policy` values?**

There are three in the Claude Tag API (beta, limited to Claude Enterprise organizations). Each is an object that sets Claude's behavior while a Slack guest is in the channel:

| Value | claude.ai name | Claude's behavior |
| --- | --- | --- |
| `{"type": "allow"}` | **Full access** | It answers. |
| `{"type": "restrict"}` | **Restrict** | It doesn't answer. |
| `{"type": "channel_only"}` | **Channel only** | It answers using only the Bundles attached to the channel itself. |

Not every organization has `channel_only`. A request that sets it where it's unavailable comes back with `400`. When no level sets a guest policy, `{"type": "restrict"}` is the value that applies.